Claude for Manufacturing, an Anthropic plugin, includes a process for investigating a failed inspection. A quality engineer can have Claude document the failure, check past reports for the same problem, rank the likely causes and draft the corrective action report. The plugin's Microsoft 365 connector lets Claude find procedures, supplier emails and exported reports in shared folders and inboxes.